**OAuth client options for a Claude custom connector**

"Claude's OAuth client (CIMD)," "Automatic registration (DCR)," and "Your own OAuth client" are the three ways Claude can identify itself to a remote MCP (Model Context Protocol) server. They appear when you add a custom connector and set Sign-in method to "OAuth," both on Pro and Max plans and in the owner's setup for Team and Enterprise organizations. Select "Your own OAuth client" only if the server's documentation says it requires a client that you register yourself.